`simple_calculation.py`, the runway and burn rate calculator of the example Chief of Staff agent in Anthropic's claude-cookbooks repository, is run with Python and takes two arguments on the command line. The total runway comes first and the monthly burn second:

```bash
python scripts/simple_calculation.py <total_runway> <monthly_burn>
```

The agent's CLAUDE.md context file illustrates the usage with this example call, passing 10000000 and 500000:

```bash
python scripts/simple_calculation.py 10000000 500000
```